A rollout plan written by Claude Opus 5.6 might list the steps yet include no timeline and no waiting periods, and an estimate for an assigned task usually reflects the model doing the job rather than a person. The estimates are rough ones, based on the approximate writing speed that the API reports to the model in the system prompt. The fix is in the prompt: request a timeline and identify who performs the work, as in "Include a timeline; our operations team will carry out these steps."